A mistake in the prompt, spotted minutes after submitting a bulk Claude job, is a good reason to halt it while it is still processing. All that is needed is the batch ID. The stop does not complete at once, so the returned object reports `processing_status` as `canceling`. The call goes to the cancel endpoint of the Message Batches API, shown here with the Python SDK:

```python
import anthropic

client = anthropic.Anthropic()

MESSAGE_BATCH_ID = "msgbatch_01HkcTjaV5uDC8jWR4ZsDV8d"

message_batch = client.messages.batches.cancel(MESSAGE_BATCH_ID)
print(message_batch)
```